## No token at the collector for developers signed in with Google

If telemetry from Claude Code in the terminal reaches an organization's OpenTelemetry collector with no token although **Collector authentication** is set to **Reuse the inference credential**, check how developers sign in. Claude Code never passes on the token from in-app Google sign-in. A credential has to come another way, through headers that a script supplies. The Enterprise Admin Console field for that script is **OTLP headers helper script**, and it runs only on computers that accept the organization's commands.